# How to add a new tool mid-conversation with the Claude Python SDK

This recipe gives `claude-opus-5-6` a tool that was missing from the Messages API request's `tools` array, using an inline definition in a system message. The feature is in beta on the Claude API, Claude Platform on AWS, Claude Models on Google Cloud (Anthropic managed) and Microsoft Foundry.

1. Call `client.beta.messages.create` with `betas=["inline-tools-2026-09-15"]`. That single header also enables adding and removing tools by reference, so `mid-conversation-tool-changes-2026-07-01` can stay out.
2. Leave at least one tool in `tools` without `defer_loading: true`. A tool search tool satisfies this. With only deferred tools, the first inline definition causes one full prompt cache miss.
3. Append a `role: "system"` message whose `tool_addition` block wraps the tool in a `tool_definition`.

```python
import anthropic

client = anthropic.Anthropic()

response = client.beta.messages.create(
    model="claude-opus-5-6",
    max_tokens=1024,
    betas=["inline-tools-2026-09-15"],
    tools=[
        {
            "name": "get_weather",
            "description": "Get the current weather for a location.",
            "input_schema": {
                "type": "object",
                "properties": {"location": {"type": "string"}},
                "required": ["location"],
            },
        },
    ],
    messages=[
        {"role": "user", "content": "How many orders shipped yesterday?"},
        {
            "role": "system",
            "content": [
                {
                    "type": "tool_addition",
                    "tool": {
                        "type": "tool_definition",
                        "definition": {
                            "name": "db_query",
                            "description": "Run a read-only SQL query against the analytics database.",
                            "input_schema": {
                                "type": "object",
                                "properties": {"sql": {"type": "string"}},
                                "required": ["sql"],
                            },
                        },
                    },
                },
            ],
        },
    ],
)

for block in response.content:
    if block.type == "tool_use":
        print(block.name, block.input)
```

4. Read the result as you would for any tool. After the system message, `db_query` is callable exactly like `get_weather`, and a call arrives as a `tool_use` block with the name `db_query` and an `input` holding `sql`.

Retry logic needs no special handling for the definition. A second copy that is identical to the first has no effect, so a client can resend it safely.